**Four mistaken beliefs about model names and credentials in self-hosted Claude Managed Agents**

**"`model_id_overrides` can point an agent at a different model."** It can't. The setting exists for a cloud account that holds a model under an ID other than the one the server sends. You uncomment its lines in the provider's settings and pair the Claude API ID with the account's ID. The server builds each request for the model that the agent names, so the two IDs must identify one and the same model. This mapping for the `vertex` provider is valid:

```yaml
inference:
  provider: vertex
  region: us-east5
  project_id: my-project
  model_id_overrides:
    claude-haiku-4-5: claude-haiku-4-5@20251001
```

**"A gateway that uses the same IDs as the Claude API needs no map."** With `inference.provider: gateway`, which sends calls to a model gateway that you run, the server refuses every model absent from `inference.gateway.model_map`. An identical pair such as `claude-opus-5-6: "claude-opus-5-6"` still has to be written out. All values are quoted, and under `format: vertex-raw-predict` a value can't include a colon.

**"The `rawPredict` format requires Google credentials on the server."** Under `format: vertex-raw-predict`, the server obtains no Google credential. It authenticates with the gateway's own credential, taken from the same `credentials` block that the other formats use.

**"The gateway key always travels in `x-api-key`."** The default is `Authorization: Bearer <key>`. The key moves to another header only when `inference.credentials.send_as` names one, as `send_as: { header: x-api-key }` does.